`CLAUDE_CODE_USE_ANTHROPIC_GOOGLE_CLOUD`, when you have set it, redirects the troubleshooting for Claude Code's `Google Cloud credentials expired or invalid` error. Instead of the recovery steps for Google Cloud's Agent Platform, such as running `gcloud auth application-default login`, refreshing a gateway token, or checking `GOOGLE_APPLICATION_CREDENTIALS`, follow the steps for Claude Models on Google Cloud (Anthropic managed). If the hint says credentials are managed by this environment, retry or contact your administrator.